# Questions and answers: rolling out an NDA review skill in Claude

*How does a finished review become a skill?*

A skill is a saved workflow that Claude can repeat. You create one from the chat where the NDA review happened. Send a message there along these lines: "Save the way you did this review as a skill named nda-first-review, so any reviewer on my team can run it on a new NDA. Keep every step and its order. The skill must never send, sign, or forward anything." Save the skill once Claude is done.

*What does a run of the example skill produce?*

It produces a doc. The recommendation is at the top, the items needing a lawyer's decision are listed, and the ending gives sources and assumptions. Nothing is sent, signed, or forwarded.

*How do I check that the skill matches my original review?*

Run one test on a known input. Start a new chat in your NDA playbook project (the Claude project holding your playbook files and instructions), attach the same NDA, and type `/nda-first-review`. Then compare the two reviews.

*And for new agreements?*

The routine is identical: a new chat in the project, the new draft attached, and the same command.

*Can my colleagues use it?*

On Team and Enterprise plans you can share the skill with the other reviewers, unless your organization has skill sharing off. They run it on their own NDAs, and their reviews come back in the same format as yours.